**Comparison: Practices to Confirm and Probes to Run in the Zoom Video SDK macOS Runbook**

The partner-built Zoom plugin for Claude, in Anthropic's knowledge-work-plugins repository, includes a preflight runbook for Zoom Video SDK apps on macOS. It contains two kinds of item. Some are practices that a developer confirms in the app's design, while others are quick probes, short trials with a stated passing result. The pairings below group them by topic.

**Media streams.** As a practice, the runbook says to reconcile subscribe and unsubscribe transitions for video, audio and share streams. The related probe passes when audio and video publish-subscribe operations complete with the expected callbacks. Share streams appear in the practice but are not named in the probe.

**Leaving and coming back.** The cleanup practice is to leave or end the session, release helper and client resources, and remove event listeners to avoid duplicate callbacks on rejoin. Its counterpart probe passes when a leave followed by a rejoin works with no leaked listener or stream state.

**Getting into a session.** The remaining probe is that token issuance and the join flow succeed once, end-to-end.

**Practices that no probe names.** Participant state should be keyed by user and session IDs. Reconnect and device-change events should be handled as first-class state transitions. SDK version compatibility should be re-checked before deployment updates. None of the three probes mentions these items, so they are confirmed through the runbook's separate checks on event and state handling and on cleanup and upgrades.